Leasing agents at a property management company were told that a tenant-letter plugin had shipped, but none of them can find it in Claude. The developer had created it minutes earlier with `POST /v1/organizations/plugins`.

Creating a plugin through the Claude Enterprise Plugins API does not give anyone access. The new plugin has no installation settings, the values that determine who can use an organization-owned plugin. It inherits the default of its marketplace, the container that holds it, carried in `default_installation_preference`. Unless someone has set that default, the result is `not_available`, and the plugin is hidden.

There are two fixes. The developer can give this plugin its own setting, such as `available` or `auto_install`, through `POST /v1/organizations/plugins/{plugin_id}/installation_settings/{target}`. Alternatively, someone can set a default on the marketplace, which plugins without their own organization-wide setting then inherit.